**Six limits for a Claude agent task**

Claude API agents have six limits for overlong tasks. Each is either a stop (enforced from outside the model) or a signal (a count the model sees and paces itself to):

- `max_tokens`: a stop by the API, counting tokens.
- A task budget: a signal, counting tokens.
- A turn cap: a stop by your code, counting calls.
- A last-call message: a signal, counting calls.
- A timeout: a stop by your code, counting seconds.
- A clock shown to the model: a signal, counting seconds.